Measuring how long Claude API calls take can mean writing a little new code, which raises the question of where to put it. The answer depends on what the project already has. The code goes into the eval's runner, meaning the program that runs the project's quality evaluation. For an application that does no logging itself, the alternative is to put that timing code behind a flag.